A marketing analyst at a large retailer has added a few things to Claude over the months, some of them her own, and she wants one place to see all of it. Her company is on a Claude Enterprise plan.

That place is the Plugins page. On December 7, 2026, Anthropic announced in the Claude changelog that the Plugins page is now available on Enterprise plans. It gives members a single page for everything they add to Claude. The ordering helps the analyst directly, because a member's own plugins are listed first. When she opens the Plugins page, the plugins that are hers appear at the top, ahead of the rest.